**Microsoft Foundry (hosted on Anthropic) and Google Cloud: matching support**

Microsoft Foundry (hosted on Anthropic) lists the same models for background compaction as Claude Models on Google Cloud (Google managed). Background compaction is the Messages API beta, enabled with `compact-2026-09-04`, that produces a summary while the conversation goes on. Both platforms cover Claude Fable 5.2, 5.1 and 5; Claude Mythos 5.2, 5.1 and 5; Claude Opus 5.6, 5.5, 5, 4.8, 4.7 and 4.6; Claude Sonnet 5.6, 5.5, 5 and 4.6; and Claude Haiku 5.5. Compared with the Claude API, only Claude Mythos Preview is missing.